**Q: I've been planning media for years, and targeting options are where I spend most of my time. A colleague told me the PubMatic connector in Claude treats catalog and targeting as a publisher feature. Is that so, and what does it include?**

Your colleague is mistaken about the account type. In the PubMatic MCP connector for Claude, the catalog and targeting capability is listed for Buyer or Activate Advertiser accounts. It covers seven things: geo-locations, devices, ad sizes, creatives, audiences, products, and deal lists. Publisher accounts are listed with other capabilities, namely reporting and insights, deal and PMP operations, and inventory. What appears in Claude is limited to the tools your authenticated PubMatic account is entitled to.